The in-app user OAuth callback flow is what the Zoom plugin's Team Chat runbook (anthropics/knowledge-work-plugins) recommends for the user demo in place of manual copy/paste. It has five steps. A UI button prompts the backend to generate the authorize URL with `state`. The browser redirects to the Zoom consent page. The callback validates `state` and exchanges the `code` server-side. The token is stored where the UI expects it: session, database, or local storage for a demo. Finally the user is redirected back to the user demo.